An engineer at an art school wants students to see an instructor's brushstrokes in high definition in the school's browser app. According to the video-rendering guide in the Zoom plugin for Claude, HD video in the Zoom Video SDK for Web, meaning 720P or 1080P, requires WebRTC mode. She turns it on at initialization by adding `webrtc: true` to the options passed to `client.init()`:

```javascript
await client.init('en-US', 'Global', {
  patchJsMedia: true,
  webrtc: true,  // Required for HD video
});

const element = await stream.attachVideo(userId, VideoQuality.Video_720P);
```

With that option set, the higher quality levels become usable in `attachVideo()`. The guide's example also checks `stream.isSupportHDVideo()` to see whether the device supports HD before attaching at `VideoQuality.Video_1080P`.